**The Anthropic-side memory store in self-hosted sessions**

A memory store in Claude Managed Agents remains the source of truth on Anthropic's side even when the session runs in a self-hosted environment, where tools execute on your infrastructure against a synced working copy. Memory versions, redaction, and viewing or editing in the Console work just as they do for cloud sessions. When the agent reads or writes a memory, the action appears in the session's event stream as an ordinary tool event.